**Questions and answers: Claude, patients and clinicians**

The answers below draw on Anthropic's healthcare solutions page for Claude and keep each claim with the party that made it.

**Is any organization using Claude to address physician burnout?**
Banner Health is, according to Anthropic's case study summary. The organization built an AI platform that is helping its physicians focus on patient care.

**Has Claude been used to find patients who would be missed?**
Anthropic's summary of the Qualified Health case study says so. Qualified Health uses Claude to identify patients who qualify for life-saving treatments but would otherwise go undetected.

**Does Claude play a part in care outside the hospital?**
Vijay Kedar, Founder and CEO of Tomorrow Health, describes that use. "Home-based care is becoming the center of gravity in healthcare but the infrastructure was never built for it," he says. Kedar presents Tomorrow Health's frontier AI, which is powered by Claude, as reimagining how care is coordinated, governed and delivered outside the hospital, turning fragmented processes into intelligent systems that can scale with patients' needs.

**Which data partners does Anthropic name for healthcare?**
Function, HealthEx, Apple Health and Android Health Connect are the examples given. Anthropic calls this network of data partners an expanding one.

**What does Anthropic say about its commitment to the field?**
The company says it is investing in healthcare for the long term. It cites a dedicated healthcare team alongside the data partner network.